**Why `/config` shows no style menu in the Desktop app**

Typing `/config` while using Claude Code in the Desktop app takes you to **Settings > Code** or **Settings > Claude Code**. The menu that the terminal displays for that command does not appear there. To change the tone and format of Claude's responses in the Desktop app, edit a settings file instead, for example `.claude/settings.local.json`, and put the name of the style in it with matching letter case. The field that holds the output style is `outputStyle`:

```json
{
  "outputStyle": "Concise"
}
```